A bookkeeper at a marketing firm sees 480cr charged for a 12-second 1080p clip that had been quoted at 252cr. The QuickDesign skill (quickdesign plugin, anthropics/claude-plugins-community) documents this mismatch for Seedance 2.0 Reference-to-Video and calls it a known bug in the BFF runtime, not in the CLI. The registry prices a job as `per_second × duration`, for example 12s × 21cr/s = 252cr at 1080p. When the registry cache is cold, the current BFF runtime occasionally falls back to a legacy formula, `(duration/5) × 200`, which gives 480cr for the same 12 seconds. To check a job, the skill says to look up its actual `token_cost` by request ID and compare it with the registry compute:

```bash
quickdesign video status seedance <reqId>
quickdesign cost seedance-2.0-r2v -d 12 -r 1080p
```